After switching her beekeeping advice app to a different Claude model, a developer notices that hive diagnoses arrive instantly, with no reasoning behind them. Her request body never mentioned reasoning, and the previous model did it unprompted.

Claude models differ here: some think by default, and others answer without thinking unless the request asks. The way to ask on the Claude API is adaptive thinking, in which Claude determines whether a request needs reasoning and how much. She turns it on by setting `thinking` to `{"type": "adaptive"}`, as in this Python SDK call:

```python
client = anthropic.Anthropic()

response = client.messages.create(
    model="claude-opus-5-6",
    max_tokens=16000,
    thinking={"type": "adaptive"},
    messages=[{"role": "user", "content": "Why might a strong hive dwindle in late summer?"}],
)
```

That request works on both kinds of supported model, so she needs no separate path for models that think by default. Easy questions can still come back with no thinking block.